# Questions about loading a Claude Code mod with `--plugin-dir`

A mod is a Claude Code plugin whose hooks, the functions in its hooks module, run when events happen. Mods need Claude Code v2.1.287 or later. The `--plugin-dir` flag loads a plugin directory for one session without installing it, as in `claude --plugin-dir ./first-mod`.

**Why am I asked to approve Claude's edits to the mod in `acceptEdits` mode?**
The directory passed to `--plugin-dir` is a protected path. In both `acceptEdits` and `default` permission modes, each edit that Claude makes to the mod needs your approval.

**New files appeared under `.claude-plugin/types/`. Where did they come from?**
Claude Code wrote them. They are TypeScript declaration files, produced when it loads a mod from `--plugin-dir` in an interactive session, and also when it loads a mod that Claude wrote for you.

**What are they for?**
They let your editor autocomplete and type-check hooks. They describe the exact events, mods API methods and elements in the Claude Code version you are running.

**How does the editor know the fields of a Bash tool call?**
`claude-code-tools/index.d.ts` declares the inputs and results of the built-in tools. In a hook, `e` is the event's input, and comparing `e.tool` narrows its type:

```javascript
on('tool.call', async ($, e, next) => {
  if (e.tool === 'Bash') {
    // e is narrowed here
  }
  return next(e)
})
```

**Are MCP tools typed as well?**
Their inputs are. `claude-code-mcp/index.d.ts` declares the inputs of the session's MCP tools. Claude Code updates that file when the mod hot-reloads while a server is connected, and a hot reload happens when the hooks module's code changes during an interactive `--plugin-dir` session.